A team running automated checks on its online shop captures a picture of the page after every single click and keystroke, and wonders whether all those images are necessary.

They aren't. With the browser use tool on the Claude API (`browser_toolset_20260801`), the executor, the code that runs Claude's calls against the browser, doesn't need to return a screenshot after each call. A batch, meaning several calls in one turn, typically ends with an observation call: `screenshot`, `read_page`, or `get_page_text`.

To save a round trip, the team can volunteer an observation. The application attaches a fresh screenshot or accessibility tree as an extra content block on the last result in the batch. Placement has one restriction: a tab-management result (`new_tab`, `switch_tab`, `close_tab`, or `list_tabs`) must be exactly one `browser_state` block. If the batch ends with such a call, the observation goes on the last result that isn't a tab-management call.